**Event types in a Claude Messages API stream**

Each stream, requested with `"stream": true`, sends its server-sent events in this order:

1. `message_start` contains a `Message` object with empty `content`.
2. A series of content blocks follows. Each has a `content_block_start`, one or more `content_block_delta` events, and a `content_block_stop`.
3. One or more `message_delta` events indicate top-level changes to the final `Message` object, such as its `stop_reason`.
4. A final `message_stop` event ends the stream.